**Q: I've mapped every field that Claude's usage and cost reports return. Is it safe to hard-code that schema and raise an error on anything else?**

No, strict matching is risky here. Field names and available options in the Usage & Cost Admin API may evolve as the API matures, so production code should always handle unknown values gracefully. The Claude Cookbook's Python examples read result fields with `.get()` and a default, so a missing key does not crash the job. With `result` as one entry of a time bucket's `results` list:

```python
description = result.get("description", "")
currency = result.get("currency", "USD")
amount = result.get("amount", 0)
```

If you sort values such as cost descriptions into categories, give unrecognized ones a fallback path. The official API documentation holds the latest field definitions.